A game studio wants an agent to work through dialogue files and translate them. Some scripts contain dark material, so the lead developer asks two things before choosing a host: where can the agent report that a turn was declined for policy reasons, and how mature is that reporting?

For Managed Agents, this behavior is called a streaming refusal: a safety classifier stops the response, the turn ends and the session goes idle. Its status in Managed Agents is Beta. It covers all models, so model choice doesn't narrow it. Platform choice does, because Managed Agents support is listed only for the Claude API and Claude Platform on AWS.

On either of those two platforms, the studio watches for the `session.status_idle` event in the session's stream and treats the turn as refused if `stop_reason.type` or `stop_details.type` is `"refusal"`.